**`PostToolUseFailure` hook input in Claude Code**

A `PostToolUseFailure` handler receives JSON with the same `tool_name` and `tool_input` fields that `PostToolUse` gets. Error information is added at the top level: `error`, a string describing what went wrong, plus the optional `is_interrupt` and `duration_ms`. When the failing tool is an MCP tool, the `mcp_server` object is included too. A failed `npm test` run through Bash might deliver these fields, among others:

```json
{
  "hook_event_name": "PostToolUseFailure",
  "tool_name": "Bash",
  "tool_input": {
    "command": "npm test",
    "description": "Run test suite"
  },
  "error": "Exit code 1\nError: Cannot find module 'express'",
  "is_interrupt": false,
  "duration_ms": 4187
}
```